**Question.** `stream.text` is too high-level for what I'm building, a trace viewer for tool-calling requests to Claude. Does the Ruby SDK expose individual events, and how do I tell them apart?

**Answer.** Iterate the stream itself. In the Anthropic Ruby SDK, `stream.each` on a new stream created with `tools:` yields two kinds of events: the raw events and the SDK's helper events. Select the ones you want by class with `event.is_a?(...)`. This loop keeps only the event that carries fragments of tool input:

```ruby
stream.each do |event|
  print(event.partial_json) if event.is_a?(Anthropic::Streaming::InputJsonEvent)
end
```

Run the loop on a new stream from `client.messages.stream`. Afterwards, `stream.accumulated_message` gives your viewer the message itself, including tool input in parsed form.